**Q: Users type the meeting number into a box in my Electron app. Can I just hand whatever they enter to Zoom's SDK?**

Check it first. Zoom's Electron Meeting SDK is covered by a Join Meeting Pattern example in the partner-built Zoom plugin of Anthropic's knowledge-work-plugins repository, and the first of its three operational checks is "Validate meeting number format before SDK call." The meeting number is one of the inputs collected in step 1 of the flow, along with the display name and the passcode/credential strategy. The format check belongs between collecting that input and calling the join/start meeting API.